A coffee-subscription company wants a file comparing rival prices, judged against a checklist without anyone reading drafts. The developer has a session ready and needs the exact call.

Claude Managed Agents handles this with an outcome: a `user.define_outcome` event whose rubric the harness uses to grade each iteration while the agent revises until it passes. In the Python SDK:

```python
STARTER_RUBRIC = """# Report rubric
- Output is a single `report.md` in /mnt/session/outputs/
- Every claim cites a source URL
"""

client.beta.sessions.events.send(
    session_id=session.id,
    events=[
        {
            "type": "user.define_outcome",
            "description": "Write a competitor-pricing report as report.md",
            "rubric": {"type": "text", "content": STARTER_RUBRIC},
            "max_iterations": 5,
        }
    ],
)
```

`max_iterations` is optional, defaulting to 3 with a maximum of 20. This event replaces `user.message` as the kickoff; the two are never sent together. Since the job reads live prices, the agent needs `web_search` and `web_fetch` enabled, and under `limited` networking the sites must appear in `allowed_hosts`.